Outside of a spreadsheet that HR emails around, a nonprofit's staff attorney has no organized record of who is on leave. No HR system is hooked up to his tools, and he wonders whether an automated deadline check can work for him at all.

The `leave-tracker` skill in Anthropic's `employment-legal` plugin (GitHub repository anthropics/claude-for-legal) anticipates this. It normally works from a connected HRIS, meaning a human resources information system, or from this file:

```
~/.claude/plugins/config/claude-for-legal/employment-legal/leave-register.yaml
```

When no HRIS is connected and that file doesn't exist, the skill tells Claude to prompt the attorney to do one of two things. He can upload a leave spreadsheet, or he can add entries with another command:

```
/employment-legal:log-leave
```

Since he already has HR's spreadsheet, uploading it is the option that fits his case.